A developer finds a security flaw in a file that no one on the team wrote by hand, because a tool produces it from another piece of source. Should he patch the file in front of him or the thing that creates it? Semgrep, a cybersecurity company, saw this case when comparing models, as Anthropic's case study recounts. Staff Engineer Bence Nagy said that "Claude 3.7 Sonnet demonstrated remarkable code analysis capabilities with deeper contextual understanding." He gave the example: "It was the only model that recognized a vulnerability in an auto-generated file, advising developers to fix the generating source rather than editing the output file directly." By Nagy's account, then, Claude 3.7 Sonnet's advice was to change the generating source, and no other model recognized the case.